**Briefing for IT and Admins: Skill Usage Reporting in Claude Tag**

**What was announced.** On October 26, 2026, Anthropic added an entry to its changelog describing a Skills view in Claude Tag analytics. The feature carries a beta label. It shows which skills get used in Slack channels.

**Who it is for.** Anthropic lists the Skills view for two account types, Team and Enterprise. The listed surface, meaning the place where the feature applies, is Slack, and the listed department is IT and admins.

**Why Anthropic says it matters.** The company frames the view around cost. In its words, "Use and spend now sit side by side." The stated aim is that an organization can see which of its attached skills are earning their place in its spend and take off the ones that aren't.

**Who can open it.** Although the feature is aimed at IT and admins, the access rule is tied to the dashboard: anyone who can view the organization's Analytics dashboard can open the Skills view.

**How current the data is.** The view refreshes once a day.

**Points to note when sharing this internally.** The Skills view was in beta at its October 26, 2026 announcement, it covers skills attached in Slack channels, and it is listed for Team and Enterprise accounts.